**Why tools on a laptop-based MCP server are unavailable during deep investigations**

Tools served by an MCP server running locally, for example on a user's laptop, can't currently be called by one of Claude's investigation features. MCP is the Model Context Protocol, the open standard that connects AI applications to tools and data, and its servers can be local or remote. Someone expecting Claude to use local server tools should know that this limitation applies to Advanced research.